Priya does freelance web work and worries that a tool which scaffolds her Claude Code plugin will guess at what she meant and leave her with broken files she cannot check.

The `/plugin-dev:create-plugin` command in Anthropic's plugin-dev toolkit addresses both worries through the way it runs. At each of its eight phases it asks clarifying questions, so Priya supplies her intent along the way. It loads the relevant skills automatically, sparing her from choosing among the toolkit's seven skills herself. When the plugin needs an agent, the command uses agent-creator for AI-assisted agent generation. To check the results it runs validation utilities such as `validate-agent.sh` and `validate-hook-schema.sh`, and it then guides her through testing and verification. The workflow also follows plugin-dev's own patterns. She starts it with `/plugin-dev:create-plugin`, optionally followed by a description.